The slow-command reminder, a system message that asks Claude Opus 5.6 to speed up tests, builds, and scripts, carries its own safeguards. The model is told not to save time in ways that could overload the computer, damage the user's project, or make results less reliable. Before deleting something it didn't create, it should look at the contents and ask first if they include anything the user didn't mention. It should still ask for authorization when it normally would, and keep working if the user asked it to.